On a school's administrative staff, Owen is the only person who regularly delegates work to Claude Cowork. The others have watched from a distance and say they wouldn't know where to begin. Owen would like to help without preparing a formal training session.

Sharing what he has already built is a practical route. A Claude Cowork user can share three kinds of things with their team: a use case they found valuable, a workflow that produced great results, or a skill they have built. The Claude Academy course "Introduction to Claude Cowork" suggests this because it can be what teammates need to get more comfortable working with Claude. Owen might pick the one workflow that gave him his best results this term and walk his colleagues through it.